The cronoprogramma skill belongs to Plintify, a Claude plugin for Italian construction documentation, and builds the works schedule as a designer or a contractor would. Its marketplace listing says the durations are derived from labour (manodopera). The formula it states is "uomini-giorno = importo × incidenza ÷ costo giornaliero dell'operaio": man-days equal the amount multiplied by the labour incidence, divided by the worker's daily cost.